Bidders at an online charity auction ask an assistant for the current high bid, and it sometimes quotes a figure that the page no longer shows.

The Claude API's web fetch tool caches results to improve performance and reduce redundant requests, so returned content might not reflect the latest version at the URL. The cache is managed automatically, and its behavior may change over time for different content types and usage patterns. Setting `use_cache` to `false` (the default is `true`) fetches fresh content:

```json
{
  "type": "web_fetch_20260309",
  "name": "web_fetch",
  "use_cache": false
}
```

The parameter requires `web_fetch_20260309` or later, including `web_fetch_20260318`. Microsoft Foundry deployments hosted on Azure support only `web_fetch_20250910` and lack it. Bypassing the cache increases latency, so reserve it for rapidly changing sources like bid pages, or for users who explicitly request fresh content.